To forecast next year's spend, the developer of a car-dealership service-desk bot copies the Claude Opus 4.5 spreadsheet, changes the input price to that of Claude Opus 5.6, and leaves the cached-token formula untouched. The forecast comes out too high, because the price of a prompt cache read, as a share of base input, varies by model.

On Claude Opus 4.5 the share is 10%, or $0.50 against $5 per million tokens. Claude Opus 5.6, its recommended replacement, reads from cache at 5% of a $4 base input price, which works out to $0.20 per million tokens. That 5% rate also applies to Claude Opus 5.5, Claude Sonnet 5.6 and Claude Sonnet 5.5. A lower rate of 2.5% covers Claude Fable 5.2, Claude Mythos 5.2, Claude Fable 5.1 and Claude Mythos 5.1. The spreadsheet needs one rate per model.